`control`, `action`, `status`, `previous_status`, and `review_date` are the fields that an `org_security_control_attestation_updated` activity adds to the standard Activity object in the Activity Feed of Anthropic's Compliance API. All five are strings. The first of them, `control`, holds the identifier of the security control that the attestation applies to, with values such as `oauth_conditional_access` and `directory_sync_enabled`. Code should treat that identifier as an opaque string.